**What does `float` turn into when the Claude PHP SDK builds a JSON schema from my class? And the other types, while you're at it?**

`float` becomes `"number"`. For structured outputs, the Claude PHP SDK infers JSON Schema from native PHP 8 property types: `string` maps to `"string"`, `int` to `"integer"`, `bool` to `"boolean"` and `array` to `"array"`. A property typed as a class that implements `StructuredOutputModel` becomes a nested object.

```php
use Anthropic\Lib\Concerns\StructuredOutputModelTrait;
use Anthropic\Lib\Contracts\StructuredOutputModel;

class Product implements StructuredOutputModel
{
    use StructuredOutputModelTrait;

    public string $name;  // "string"
    public int $stock;    // "integer"
    public float $price;  // "number"
    public bool $onSale;  // "boolean"
}
```

Arrays come with a limit. They get an `items` schema only when the element type is a declared nested `StructuredOutputModel`, and arrays of scalars stay an unconstrained `{"type":"array"}`.